**Q: noob question: how does a data file get into the sandbox before a Claude Managed Agents session starts?**

It takes two steps. Upload the file through the Files API, then attach it as a file resource that refers to the upload by its `file_id`:

```
{type: "file", file_id, mount_path}
```

`file_id` identifies the uploaded file and `mount_path` says where it is mounted for the session. One restriction matters when you design the job: files seeded this way are read-only. The agent can use the file as input, but a plan that has it edit the mounted file in place won't work. Seed files only when the job refers to them. For a whole repository, use the `github_repository` resource instead.